**`skills-dir` in `blockedMarketplaces`**

`{ "source": "skills-dir" }`, when placed in the Claude Code managed setting `blockedMarketplaces`, prevents skills-directory plugins from loading. A skills-directory plugin is a folder carrying a `.claude-plugin/plugin.json` that a user keeps in a skills directory. The block reaches both locations, `~/.claude/skills/` and a project's `.claude/skills/`.

```json
{
  "blockedMarketplaces": [
    { "source": "skills-dir" }
  ]
}
```